**Starting every Claude Code session in plan mode**

To have Claude research and propose changes first by default, the setting to change depends on where the Claude Code session starts. Conversations launched by the VS Code extension ignore project settings when choosing a starting permission mode, so they need an entry in VS Code user or remote settings:

```json
"claudeCode.initialPermissionMode": "plan"
```

A project's terminal sessions do take their default from the project, so for them you edit `.claude/settings.json` and give `defaultMode` the value `plan`.